**Q: My job scheduler needs two things from each Claude fast mode response: what's left, and when it refills. Which headers?**

Four response headers cover this for fast mode (requests with `speed: "fast"`), split between input and output tokens.

For what's left:
- `anthropic-fast-input-tokens-remaining`: remaining fast mode input tokens
- `anthropic-fast-output-tokens-remaining`: remaining fast mode output tokens

For the timing:
- `anthropic-fast-input-tokens-reset`: the time when the fast mode input token limit resets
- `anthropic-fast-output-tokens-reset`: the time when the fast mode output token limit resets

These values track the dedicated fast mode rate limit, not your standard limits. If a request does exceed the limit, the Claude API returns a `429` error, and its `retry-after` header says when capacity is available.